Months ago, an independent developer put a compact piece of his inventory app into Claude, where it shows up within the conversation. His customers now ask for the entire app there, and he wants to know if that is possible.

Anthropic's November 10, 2026 update makes it possible. His compact piece is an MCP App, built on MCP Apps, the open extension to the Model Context Protocol that lets an MCP server bring its own interface into AI applications. Before the update, MCP Apps in Claude mainly appeared as interactive views in the conversation. Claude now supports more of the extension, such as app tools, along with embedded sites, so a developer's full app can run inside Claude.

Support for these capabilities was released in public preview for developers. Anthropic said developers could start building with them that day and pointed them to its docs.